At an insurance software firm, Victor's team has a rule against shipping beta calls to production. Their C# tool for reading usage statistics, capping spend and assigning roles has therefore been stuck in staging.

Version 13.4.0 (2026-11-02) of the Anthropic C# SDK removed the obstacle by adding generally available (GA, meaning non-beta) methods for analytics, spend limits and RBAC (role-based access control). After upgrading to 13.4.0 or later, Victor can switch the tool to those GA methods.

The release added two other things his team may need to handle. There were two new session error types, `tool_use_limit_reached_error` and `compaction_limit_reached_error`, which code that inspects session errors can check for by name. External Keys and Workspaces also gained a `user_profile_id` field.